**Q: We haven't set up a profile for the privacy-legal plugin yet. Can I still try use-case-triage?**

Yes, in provisional form. If the plugin's configuration file (`~/.claude/plugins/config/claude-for-legal/privacy-legal/CLAUDE.md`) is missing or contains `[PLACEHOLDER]`, the use-case-triage skill from Anthropic's anthropics/claude-for-legal repository offers two choices. You can run `/privacy-legal:cold-start-interview`, which takes 2 minutes, to configure your practice profile and get a tailored triage. Or you can say "provisional" and have the triage run against generic defaults: US jurisdiction, middle risk appetite, lawyer role and no playbook. On that path every output is tagged `[PROVISIONAL — configure your profile for tailored output]`.